September 28, 2027 is the earliest date on which one legacy Sonnet model can be retired, exactly a year after its release on September 28, 2026. That model is Claude Sonnet 5.5, called with the ID `claude-sonnet-5-5`. It remains available under the status Active (legacy). A newer model holds the place of current Sonnet model, namely Claude Sonnet 5.6, and moving to it is worth considering for anyone still on version 5.5.